**Conflict warnings: what they signal**

A warning in the worker's log is the single sign that a memory conflict cost an agent its work in a Claude Managed Agents self-hosted sandbox (beta). A conflict is a memory changed in both the store and the sandbox since the previous sync. For a `read_write` store whose stored version changed, the worker keeps that version and drops the agent's edit or deletion. The agent's tool call had already succeeded, and nothing notifies the agent afterward, so the log is where to check.